# Briefing for budget owners: what engineers see when Claude spending stops

People who manage the Claude API budget can help during an outage if they know how each financial control appears to the application. There are three kinds, and each has its own status code.

**Limits you set.** An organization or a workspace can be given a spend limit. Once usage reaches it, the API answers with a 400, the same status that it uses for badly formed requests, so an engineer may begin by hunting for a bug in the request. Tell the team when such a limit exists. A spend limit on the Claude Code workspace is the exception, since it can come back as a 429.

**The cap on your usage tier.** Reaching the usage tier's monthly spend cap returns a 429 `rate_limit_error`. It resembles ordinary throttling, with two differences: the response omits the `retry-after` header, and requests go on failing until access resumes, however often they are repeated. Engineers can distinguish it from a rate limit in code through the error code.

**Payment problems.** A 402 `billing_error` points to billing or payment information. Those details are checked in the Claude Console (https://platform.claude.com), or in AWS Marketplace for customers of Claude Platform on AWS.

One failure on Claude Platform on AWS belongs with engineering instead. A 401 `authentication_error` concerns credentials, and on that platform it can come from the AWS credentials or from the SigV4 signature on the request.